**No Helm release here, so what do I rename?**

*We deploy the Claude Enterprise MCP tunnel stack through Argo CD in one environment and Docker Compose in another. Both already have an install called `mcp-tunnel`, and I'm adding `mcp-tunnel-3`.*

On Argo CD, give the name `mcp-tunnel-3` to the Application and to its namespace.

On Docker Compose, give it to the deployment directory, meaning the one that holds `docker-compose.yaml`. The directory matters because Compose names a project after it.

In both environments, leave the existing `mcp-tunnel` install untouched, since reusing its name can replace the running stack. Use `mcp-tunnel-3` in place of `mcp-tunnel` in each step and command for the new install only, during setup and in later work.